Zingage deployed Claude, Anthropic's AI model, as the operational backbone for home care. The deployment spans 400+ home care agencies. Anthropic's webinar page about the company lists five areas of work that Claude automates on the Zingage platform: scheduling, intake, billing, compliance, and crisis management.